The prompt panel of a diff review playground holds a structured review. It opens with this heading:

```javascript
let output = 'Code Review Comments:\n\n';
```

Each commented line then contributes a "📍 file:lineNum" location, a "Code:" entry containing the line's trimmed content, and a "Comment:" entry containing the feedback. Before anything has been commented, the panel reads "Click on any line to add a comment..." instead. The function generating both states is `updatePromptOutput()`, in the diff review template of the playground skill in anthropics/claude-plugins-official.